`<static_context>` is the XML tag that Anthropic's Claude customer support agent example places around static company or product information. The tag is text inside the Python prompt string. Each block opens with `<static_context>` and closes with `</static_context>`. In the Acme Insurance chatbot on the Claude API, the company overview, the car insurance details and the electric car insurance details each have their own pair of these tags.

```python
STATIC_CAR_INSURANCE = """
<static_context>
Car Insurance Coverage:
Acme's car insurance policies typically cover:
1. Liability coverage: Pays for bodily injury and property damage you cause to others.
...
</static_context>
"""
```